**`tool_removal` and the `failed` result alternative**

`tool_removal` is the block that stops Claude from calling a custom tool in a Messages API conversation that uses async tools. The tool's definition stays where it is, and the block withdraws the tool. It belongs to mid-conversation tool changes, which are in beta. On a model that lacks the feature, respond to each further call of the tool with a `failed` result saying that the tool is no longer available.